Anything touching the edge of a drawing's box gets cut off, so the end labels and marks of a number line, or of any other drawing, need to sit inside the box with spare room around them. Two further rules govern the same printable lesson pages: cut-outs are drawn at their true size, and elements that function only on a screen are left off. Claude works from these instructions when building a Design canvas with Anthropic's `k12-lesson-plan-creation` skill.